A teaching fellow is writing an orientation handout for incoming clinic students. He wants to list the follow-up choices they will see after generating a case summary, and he needs to know whether the list is fixed.

For the `status` skill of the legal-clinic plugin in Anthropic's claude-for-legal repository, the closing next-steps decision tree has five default branches:

1. draft the X
2. escalate
3. get more facts
4. watch and wait
5. something else

The handout should present these as defaults. The skill calls them "a starting point, not a lock-in", and it tells Claude to customize the options to the summary it just produced. A student running `/legal-clinic:status client` may therefore see choices worded differently from those following `/legal-clinic:status court`. In every case the lawyer picks among the branches.